A logistics company lets Claude reach its internal shipment tracker through a private link, and someone finds the credential pasted in a team wiki. The administrator revokes it, and now two clusters and one host are offline. Who makes the replacements, and how do they travel?

For an MCP tunnel in Claude Enterprise, the credential is a connect token, and every cluster or host using a revoked one stays disconnected until it receives a new one. An Owner (Owner or Primary Owner) opens the tunnel from **Organization settings > Tunnels** in claude.ai and creates one token under **Connect tokens** for each cluster or host that used the leaked value. Here that means three tokens. The Owner sends them through the company's secrets manager, and the engineer who runs the tunnel stack deploys each one.